`finance-get-started` is the setup skill in Windsor.ai for Finance, a Claude plugin made by Windsor.ai. It sets the plugin up and takes the user to a first answer. The steps include signing in to the Windsor.ai finance MCP server and connecting, or reconnecting, Stripe, QuickBooks, PayPal, Xero, Chargebee or Braintree.